**Backlog triage: four requests for a coding assistant on Opus 5.5**

Opus 5.5 has preserved thinking, under which the Claude API ties each `thinking` block to the `system` prompt, `tools` and messages before it. Append-only histories pass, and rewritten ones lose reasoning or fail. Each request was triaged on that basis.

**1. "Summarize only the last 20 turns and discard the rest."** Accepted. This is simple compaction, in which one summary message replaces the history, provided nothing that predates the summary is replayed verbatim.

**2. "Keep the last few turns word for word after compacting."** Accepted with a cost. Done on the client, the kept turns must be sent minus their `thinking` and `redacted_thinking` blocks, while their text and tool calls remain. Because the window rolls, the loss repeats each time we compact. We will compare that cost with `drop_block`, the setting that drops reasoning after an edit rather than returning an error.

**3. "Compact in the background."** Needs research. The on-demand compaction beta, `compact-2026-09-04`, gives background compaction an append-only form, and it does the same for the keep-tail scheme in request 2. The Compaction and preserved thinking page names the supported models and platforms. Someone must confirm that ours are listed before we measure it as another scheme.

**4. "Let plugins add tools mid-session."** Needs research. A growing tool list is an edit to `tools`. The beta `inline-tools-2026-09-15` offers an append-only form for tools learned mid-session, for definition changes under an unchanged name, and for connectors that re-list their tools. Availability has to be checked on the platform pages first.